One sentence that sums up the customer's message and one label for its intent are the two things a ticket router gets back from Claude. To obtain them, the developer supplies the wording of the support request and asks for both. The prompt that does this is called a ticket classification prompt. A rambling complaint about pop-up ads that ends with a plea for account access, for instance, reduces to the summary "The user requests help accessing their web account information." and the intent `Support, Feedback, Complaint`.